**Q: How does the xlsx skill in Anthropic's excel-demo build a brand-new spreadsheet in Python?**

It uses openpyxl. In the pattern from the xlsx skill (excel-demo, anthropics/claude-agent-sdk-demos), `wb = Workbook()` starts a workbook and `sheet = wb.active` gets the sheet to write on. A cell accepts either a plain value or a formula written as a string, `sheet.append([...])` adds a row, and `wb.save('output.xlsx')` writes the file.

```python
from openpyxl import Workbook

wb = Workbook()
sheet = wb.active

sheet['A1'] = 'Hello'
sheet['B1'] = 'World'
sheet.append(['Row', 'of', 'data'])
sheet['B2'] = '=SUM(A1:A10)'

wb.save('output.xlsx')
```

Since openpyxl stores a formula like the one in B2 as a string without evaluating it, the skill requires running `python recalc.py output.xlsx` afterward.